Some queries in a retail data dashboard return in two seconds, and others take five minutes. The developer, using `claude-opus-5-6` on the Claude Messages API, searches for a flag that marks `run_query` as a background tool and considers defining fast and slow copies of it.

No such flag exists, and one tool is enough. With async tools, nothing in a tool's definition marks it as async. The application chooses for each call whether to answer with a `tool_result` whose `status` is `"running"` and send the rows later. Possible policies include:

- Answering every call of a slow tool with a running result.
- Answering with a running result only if the tool hasn't finished after a few seconds.
- Letting the model choose through a tool input of the developer's own, such as `run_in_background`.

The second suits this dashboard. It also needs the wait tool in `tools` from the first request: `{ "type": "wait_20261101", "name": "wait" }`.